Kwame administers workstations at an architecture firm where staff have no claude.ai accounts, and all model traffic goes through a gateway that the firm hosts itself. Several employees dislike the terminal and ask for a regular desktop app for coding with Claude.

Claude Code Desktop normally requires a claude.ai sign-in, but it is the partial exception among the subscription-only features. Gateway routing can be configured in the app or by an administrator. In addition, Claude Desktop on 3P runs the Code tab on its supported cloud providers, on a self-hosted LLM gateway, or on the Claude API with an Anthropic Console API key. For Kwame's firm, Claude Desktop on 3P with the self-hosted LLM gateway fits. The exception applies to Desktop; features such as Remote Control and the Chrome extension still require signing in with a claude.ai account.